# Should an Excel workbook move into Claude Sheets? A decision guide

Claude Sheets is a spreadsheet built into Claude, offered in beta on Pro, Max, Ultra, Team, and Enterprise plans. It can import an Excel file, but the beta covers common spreadsheet work rather than everything Excel does. Four questions settle whether a workbook is a good candidate.

**Does the workbook depend on Excel's advanced features?** Claude Sheets does not support macros, VBA, Power Query, DAX, or print layout. A workbook built around any of these five is a poor fit. When a file has to remain in Excel, use Claude for Excel, which brings Claude to the files you already keep in that app.

**Is a PDF the required deliverable?** PDF export is not available yet in the Claude Sheets beta. A sheet downloads as an .xlsx or CSV file, and "Send to" lets you continue the work in another tool.

**Must the numbers refresh from another app?** A sheet can't pull live data from apps connected to Claude. Data arrives through a CSV import, an import from Excel or Google Sheets, pasting from either of those apps, or typing in the cells.

**Does the workbook rely on charts?** This is the question where Claude Sheets has the most to offer. It includes bar, line, and pie charts, and Claude can generate a wide range of other chart types.

A tracker, budget, plan, or model made of formulas and charts, which a team updates together with Claude, suits Claude Sheets. A macro-driven report laid out for printing belongs in Excel.